**Can events reveal what a run thread returned to its workflow?**

They can't. In Claude Managed Agents (beta), the value that a workflow run's thread passes back to the workflow, a server-run program written by the primary thread's agent, is captured in no event. What events can establish is that the thread finished. For that, read the primary thread's stream at `/v1/sessions/{session_id}/events/stream` and watch for the thread's `session.thread_status_terminated` event, which is suitable for things like counting completed threads.